The MCP tunnel stack in Claude Enterprise is a few containers, built from Anthropic's published images, that an infrastructure team runs in its own network so that claude.ai can use a private Model Context Protocol (MCP) server as a custom connector. This stack needs outbound network connections from that network to Anthropic. The tunnel client, `tunnel-client`, opens such connections with a connect token and stays connected. Claude's requests then travel through the tunnel client and the proxy, `mcp-proxy`, to the MCP server.